A group of university students is studying for exams and cannot agree on lunch. One wants something spicy, another is watching his spending, and nobody wants to scroll through a dozen restaurant pages comparing prices.

Zomato's listing in the Claude marketplace describes a way through this. According to that listing, the Zomato MCP server, which gives Claude access to Zomato's food ordering service, lets a user discover restaurants close by on the basis of their taste. It also lets them browse menus that carry up-to-date pricing and ratings, which speaks to the student on a tight budget. Once the group settles on dishes, the listing says a cart can be built in seconds.

The server's listed tools include `get_restaurants_for_keyword`, `get_restaurant_menu_by_categories`, `get_menu_items_listing` and `create_cart`.